**Delete**, on the API keys page of the Claude Console (`platform.claude.com/keys/api-keys`), permanently stops a Developer API key, the secret sent with each request to Claude. Unlike **Disable**, it can't be undone. The key's record does not vanish from the Admin API, however. List API Keys continues to return the deleted key, and marks it with `status: "archived"`.